**Q: Commit message for an eval made with `/claude-api build-eval`: any convention?**

Name two things in it: the flow and the baseline score. The flow is the `<flow>` part of the eval's directory, `.claude/hillclimb/<flow>/`. The baseline score is the result of the full baseline run against the model that you care about.

For a hypothetical flow called `support-triage` with a baseline of 0.82, the commit could be:

```bash
git commit -m "Add support-triage eval, baseline score 0.82"
```

The wording is yours to choose, as long as both the flow and the score appear. Before committing, stage the eval's files and write the `.gitignore` lines that keep derived and bulk output out.